**Is the Claude Code self-hosted runner's metrics endpoint local-only?**

*I assumed `/metrics` on the runner could only be reached from the same machine. Is that right?*

Not by default. The self-hosted runner, which executes Claude Code cloud sessions on your hosts, serves `/healthz` and `/metrics` on every network interface unless you restrict it. To serve them on `127.0.0.1` only, pass `--health-host 127.0.0.1`:

```bash
claude self-hosted-runner \
  --environment-secret-file /etc/claude/secret \
  --health-host 127.0.0.1
```

This flag has no environment variable counterpart, so it has to be on the command line, and it requires Claude Code v2.1.341 or later. The port is a separate setting, `--health-port`, which defaults to `8080`. Self-hosted environments are in public beta on Team and Enterprise plans.